**Can one Managed Agents session work on several outcomes in parallel?**

I'd like a financial model and then a written summary, each graded by its own rubric. I figured I could submit both goals together and let the session juggle them.

**Answer:** A session in Claude Managed Agents (beta) handles a single outcome at a time, an outcome being a described deliverable that a grader scores against a rubric. What you can do is chain them one after another. Send the `user.define_outcome` event for the model, wait for that outcome's terminal `span.outcome_evaluation_end` event, and then send a new `user.define_outcome` for the summary. An end event with `needs_revision` isn't your cue, since the agent is starting another iteration on the first outcome.